Priya has just been put in charge of writing the code that handles what Anthropic asks her organization to review, and she wants a map of the endpoints before she starts. The beta Compliance API on the Claude Platform (platform.claude.com) groups its review endpoints under `/v1/compliance/review/`, and they cover three resources. Review cases can be listed, read one at a time and answered with a conclusion. Review notices, which are Anthropic's notices to organizations, can be listed or read singly. Review items are messages that Anthropic flagged for an organization to review, and they are fetched by ID.

```
GET  /v1/compliance/review/cases
GET  /v1/compliance/review/cases/{case_id}
POST /v1/compliance/review/cases/{case_id}/respond
GET  /v1/compliance/review/notices
GET  /v1/compliance/review/notices/{notice_id}
GET  /v1/compliance/review/items/{item_id}
```

Five of the six calls read data; the one POST sends a response to a case.